**Empty `refs` folder deleted after a sandboxed command in Claude Code. How do I get it back?**

Recreate it, but do things in the right order. First close the Claude Code sessions in the folder that held `refs`, and only then make the folder again. With Bash sandboxing on, Claude's shell commands run inside a sandbox, and Claude Code can delete a new `HEAD`, `objects`, or `refs` entry once such a command ends. This close-then-recreate fix applies when the deleted entry was a file, a link, or an empty folder. It also covers a new `.git` file or an empty `.git` folder, which Claude Code can delete too. An `objects` or `refs` folder that had contents is a different case, because it can be renamed with its contents intact.